# Eight Channels Compared: Tone in the brand-review Skill

Anthropic's Marketing plugin includes a brand-review skill (`/brand-review`) that recommends a tone for each channel where a brand publishes. The eight recommendations are easier to remember in pairs.

**LinkedIn and Twitter/X.** Both are social media, yet they differ. LinkedIn calls for professional, thought-provoking, concise writing, as in "Three things we learned from running 50 campaigns this quarter." Twitter/X is punchy, direct and sometimes witty: "Your landing page has 3 seconds. Make them count."

**Blog and email marketing.** A blog post is informative, conversational and educational. A marketing email is personal, helpful and action-oriented, such as "We put together something we think you'll find useful."

**Sales collateral and press releases.** Sales material is confident, benefit-driven and specific. A press release is formal, factual and newsworthy, with lines such as "The company today announced the launch of..."

**Help docs and error messages.** Support or help documentation is clear, patient and step-by-step. Error messages are empathetic, helpful and blame-free: "Something went wrong on our end. We're looking into it."

Among the skill's punctuation and emphasis rules, emoji use also depends on the channel. Professional channels get minimal emoji or none, while social channels may use them where appropriate. The remaining rules in that group are to limit exclamation marks and never use more than one, to avoid ellipses in most professional contexts, and to avoid ALL CAPS, using bold for emphasis instead.